Consider a Claude Fable 5.2 workload of 2 million input tokens and 1 million output tokens. At the base rates of $8 and $40 per million tokens, it costs $16 plus $40, or $56. The same token counts can be billed at $28, because both the input price and the output price drop by 50% when the requests go through the Batch API.